**Migration checklist: which batch class names change when I go beta in Java?**

*I'm about to do a find-and-replace across our Claude Message Batches code. Should I just put `Beta` in front of every class?*

Don't prefix everything. On the `client.beta().messages().batches()` path of the Claude Java SDK, the result classes gain the `Beta` prefix and the params classes do not.

| Standard path | Beta path |
|---|---|
| `MessageBatch` | `BetaMessageBatch` |
| `MessageBatchIndividualResponse` | `BetaMessageBatchIndividualResponse` |
| `BatchCreateParams` | `BatchCreateParams` |
| `BatchResultsParams` | `BatchResultsParams` |

Rename the variables that hold a batch or an individual result to the `Beta` types. For the params classes, keep the names and change the import to `com.anthropic.models.beta.messages.batches`.